Employees working alongside AI agents need three kinds of understanding: how the agents work, when their recommendations can be trusted, and how to escalate a concern. The change management processes that an organization already uses for new systems can be applied to this rollout, and the message to staff should center on enhancement rather than replacement. This guidance on internal adoption is Anthropic's, from the October 30, 2025 article "Building AI agents for financial services."